**The Sourcegraph plugin for Claude Code only has two tools, sg-search and sg-file. Correct?**

No, that count mixes up slash commands with tools. The marketplace listing for the Sourcegraph plugin shows two slash commands, `/sourcegraph:sg-search` and `/sourcegraph:sg-file`, but it says the plugin has twelve integrated tools. Those twelve tools span three areas: search, code navigation and analysis. A slash command is something you type yourself in Claude Code, and it is one way of using the plugin, alongside ordinary prompts written in plain language.